**Q: Can I ask the Security posture endpoint what our control results were last quarter?**

You can't. The Compliance API's Security posture results endpoint returns no history. It answers a single question: what result each control (a recommended setting or practice, such as single sign-on) has at the time of your request.

Its purpose is reporting across the organizations under your parent organization. Each call reads exactly one organization, so a report on five organizations takes five calls.

For change over time, read the Compliance API Activity Feed, which records when someone attests to a control, changes an attestation, or clears one, and sometimes when an attestation ends automatically.